**Q:** What's the recommended `if err != nil` block after `client.Messages.New()` in Go? Right now I just print the error string and hope.

**A:** The string is a start: for an error status, `err.Error()` in the Anthropic Go SDK includes the status code and any request ID. For more, use the `errors.As` pattern to extract the `*anthropic.Error` that the SDK returns when the Claude API responds with a non-success status. From it you can read `RequestID`, print the serialized HTTP request with `DumpRequest(true)`, and print the serialized HTTP response with `DumpResponse(true)`.

```go
if err != nil {
	var apierr *anthropic.Error
	if errors.As(err, &apierr) {
		println("Request ID:", apierr.RequestID)
		println(string(apierr.DumpRequest(true)))
		println(string(apierr.DumpResponse(true)))
	}
	panic(err.Error())
}
```